`is_output` is an optional boolean on a `sandbox_path` resource, the entry that names a folder or file already present in the sandbox of a Claude Managed Agents session on Amazon Bedrock (beta). It states whether the agent writes finished work at that path. When the value is true, the model is told to put finished work there. The default is false, and null selects false as well.

```json
{ "type": "sandbox_path", "path": "/opt/results", "is_output": true }
```